A solar installation quoting agent turns on caching for its consulting model once a conversation grows past a few turns. The very next request sometimes comes back as a 400 error, although the messages were untouched.

The change was made to Claude's advisor tool (beta, header `advisor-tool-2026-03-01`), through which an executor model consults an advisor model. Altering the tool's `model`, `max_uses`, `max_tokens` or `caching`, or removing the tool, is an edit to `tools`. Such an edit invalidates thinking blocks already in the history. If the executor model runs the prefix check, the Messages API request can be rejected with a 400.

To continue, set `thinking.block_binding.prefix_mismatch_behavior` to `"drop_block"`, which makes the API drop those thinking blocks. The setting belongs on the edited request and on every later request in the conversation. It is in beta and needs the `thinking-binding-controls-2026-08-01` header in addition to the advisor header.